The join step in the Unity Lifecycle Workflow, a document in the Video SDK skill of the partner-built Zoom plugin in anthropics/knowledge-work-plugins, is where a Unity app enters a Zoom Video SDK session. It uses a topic/session name and a display identity. In the operational sequence it is step 3, coming after the backend token request and after the SDK wrapper and event handlers are initialized.